**Seven things to know about a cease-and-desist recipient**

Seven questions about the recipient get answered before drafting begins: which legal entity it is, its size and resources, its IP portfolio, its litigation history, its counsel, its risk of suing first for a declaratory judgment (DJ), and any relationship risk. The answers appear together in chat, followed by the automatic escalations they trigger and by confirmation questions for the user. In the claude-for-legal repository from Anthropic, `/ip-legal:cease-desist --send` presents this block under the heading `## Counterparty diligence — [Entity Name]`.